**The `@claude steward mute` comment**

`@claude steward mute` mutes PR Steward, Claude Code's agent for GitHub pull requests, on one pull request, so that it skips most progress-only comments and keeps working. Post it as the only text of a top-level comment; you need write access to the repository.

```text
@claude steward mute
```

PR Steward then adds the `claude-pr-steward-muted` label, and you can also add that label yourself. To unmute, comment `@claude steward unmute` or remove the label.